RAINN's Signal integration is built on a command-line interface (CLI) that Signal provides so developers can build connectors into support platforms. CTO William Bondurant described four parts of the work at RAINN, the Rape, Abuse & Incest National Network: taking that CLI, wiring it into AWS, piping the conversation into RAINN's victim services console, and implementing the redaction logic that removes personal details from messages.